Before promising a client that Claude can operate a yarn shop's desktop inventory program, a freelancer wants the smallest possible experiment: one request that shows what Claude sends back when asked to work on a screen.

The computer use tool fits, and with Anthropic's Python SDK the test takes a client and one call, without a beta header:

```python
client = anthropic.Anthropic()

response = client.messages.create(
    model="claude-opus-5-6",
    max_tokens=1024,
    tools=[{"type": "computer_toolset_20260801"}],
    messages=[{"role": "user", "content": "Save a picture of a cat to my desktop."}],
)
print(response)
```

Running this moves no mouse. When `claude-opus-5-6` wants to act on the desktop, the printed response has a `stop_reason` of `tool_use` and lists the actions it requests. The freelancer's own application has to perform them in an environment it controls and return the results.